**Q: Need to time a single Claude API request shape. Don't want to boot the whole app. Options?**

Use `latency_probe.py`, a script that comes with the `latency-optimize` workflow of the Claude API skill (`/claude-api latency-optimize`). The probe times one request shape without running your application.

Keep its scope in mind. For an agent, the wait that matters is the whole task: every call in the loop plus everything between calls, such as tool execution, queues and the application's own processing. Timing one request shape doesn't cover all of that. When comparing a change with your current setup, time both within one run, on the same tasks and from the same client, because latency varies with traffic load and time of day. The workflow needs your approval before anything billed runs.